**Kane CLI Agent Tests: an overview**

Kane CLI Agent Tests is a plugin listed in the Claude marketplace at claude.com/marketplace/plugins/kane-cli-agent-tests. Its listing presents it as a set of testing skills for a coding agent and describes the work in four parts: Claude reads the repo, proposes what to test, writes the tests that the user approves, and triages failures without weakening the checks.

According to the listing, the plugin is local by default and needs no account. It can also do real-browser runs with Kane CLI, but these runs are optional, and they stay off until the user allows them.

The plugin includes five skills. Each skill's description says when it should be used and what it does. The five are:

- `kane-failure-triage`
- `kane-pr-evidence`
- `kane-write-e2e`
- `run-kane-tests`
- `scaffold-agent-tests`

The skill for setup and planning is `scaffold-agent-tests`. It is meant to be used only when the user asks to set up, scaffold, plan or write agent tests, end-to-end tests or Kane tests, and the request must concern the app in the current repository. An end-to-end test is one that exercises an application through a whole flow, as opposed to checking one unit of code in isolation. The skill's description gives "set up agent tests for this app" as an example of a request that fits. When the skill is used, it begins by reading the repo.